A developer on a fitness app keeps trimming Claude's replies by hand, deleting an opening sentence so the remaining data can be parsed. He wants a small function that does the trimming for replies holding one JSON object.

The Claude Cookbook recipe "Prompting Claude for 'JSON mode'" (March 3, 2024, run with the Python SDK on the legacy `claude-haiku-4-5`) solves it with a slice. It finds the first opening brace and the last closing brace, then parses what lies between them, braces included:

```python
import json

def extract_json(response):
    json_start = response.index("{")
    json_end = response.rfind("}")
    return json.loads(response[json_start : json_end + 1])
```

Text outside that span is dropped. The approach suits a single object. For very long, complicated prompts that yield multiple JSON outputs, a brace search doesn't work, and the recipe has Claude wrap each item in named tags instead.